`tool_use` in the `stop_reason` field hands work to the application. Claude is calling a tool through the Messages API, so the application runs that tool and returns its result. One case needs attention: the response may include a server tool call that is still missing its result block, and that call completes in a later response. For requests that enable Resumable Messages, a beta feature in which one turn can span several requests, the Resumable Messages steps replace this standard handling.